**Q: My app needs to send Claude pictures and PDFs, and I keep hearing about caching prompts. Is any of that taught in one place?**

All three topics are in the "Features of Claude" module of the Claude Academy course "Building with the Claude API". Pictures and PDFs are handled by the Image support and PDF support lessons. Caching takes up three lessons: Prompt caching, Rules of prompt caching and Prompt caching in action. The same module also teaches Extended thinking, Citations, and Code execution and the Files API. Once those eight lessons are done, "Quiz on features of Claude" wraps up the module.